**Is there a way to slow my Compliance API client down before it gets a 429?**

Yes, read the rate-limit headers. After your key authenticates, Compliance API responses report the shared request budget in three of them:

* `anthropic-ratelimit-requests-limit` gives the budget per minute.
* `anthropic-ratelimit-requests-remaining` gives what is left in the current window.
* `anthropic-ratelimit-requests-reset` gives the RFC 3339 time at which the window resets and the full budget returns.

```http
anthropic-ratelimit-requests-limit: 600
anthropic-ratelimit-requests-remaining: 0
anthropic-ratelimit-requests-reset: 2026-04-21T14:38:25Z
```

Ease off as the remaining count falls. Two kinds of response can show a different limit in these headers: the Security posture endpoint and the remote session list called with `order_by=updated_at` can each report their own limit in place of the shared one.